A quality engineer watches a test suite fail, patches one line, reruns it, and finds another failure. She wonders whether any team has handed that fix-and-retry chore to an AI tool entirely.

Ramp's engineers have, using Claude Code. Anthropic's customer story on Ramp, the financial operations company, describes a test automation workflow in which Claude Code is connected to Ramp's testing frameworks through the command line. Within that setup, Claude Code independently analyzes test failures, makes the necessary code adjustments and reruns the tests until everything passes. The loop has three repeating steps: read why a test failed, change the code, run the tests again. Because Ramp connected Claude Code through familiar terminal interfaces, the story says the workflow integrates smoothly with the company's existing development environment.